Proving value before rolling out widely was the starting point of a three-phase AI implementation described in a Claude case study. Phase one was personal adoption. The second phase brought the tool to the organization, with domain capture and enforcement of single sign-on (SSO). The third is ongoing infrastructure work: an AI Acceptable Use Policy, Model Context Protocol (MCP) integrations and custom skills among it. This deliberate sequence is how YMCA South Australia implemented Claude.